When the Zoom Windows Meeting SDK returns an error code and a developer needs its meaning, tables exist for the SDKERR, AUTHRET, Login, BO, Phone and OBF categories. All six are gathered in one file of the Zoom plugin's `zoom-meeting-sdk-windows` skill, in Anthropic's knowledge-work-plugins repository: the Common Issues guide at `troubleshooting/common-issues.md`. Since the skill targets v6.7.2.26830, it warns that error codes may differ in other SDK versions.